**Grouping limits and the tag value limit**

Grouping limits and the tag value limit are two size restrictions on Usage and Cost Analytics API reports by project or project tag, a beta feature. Breaking either one produces a `400` error.

- **Grouping limits:** the error message states the limit that was broken. Change the request so that it fits.
- **Tag value limit:** a request can filter by no more than 20 tag values in total. Put fewer values in each request.